**Reading hints from a `ToolAnnotations` object**

`ToolAnnotations` in the Python Agent SDK holds a tool's behavioral hints, and the attribute name used to read a hint back depends on the installed `mcp` package. With `mcp` 1.x, read `.readOnlyHint`. With `mcp` 2.x, read `.read_only_hint`. The `.maxResultSizeChars` attribute is the exception, since it works on both versions.

```python
from claude_agent_sdk import ToolAnnotations

annotations = ToolAnnotations(readOnlyHint=True)

# mcp 1.x
print(annotations.readOnlyHint)
# mcp 2.x
# print(annotations.read_only_hint)
```